**Q: When I list eligibility list versions in the Claude API's beta User Profiles area, the most recent one comes first, right?**

Yes, that's right. The List Eligibility Lists endpoint returns versions newest first:

```
GET /v1/user_profiles/eligibility_lists
```

Which list you get depends on the `policy` parameter. It names the eligibility list, and the endpoint lists the versions of that list, so the first entry is the newest version of the list that `policy` names. The call is open only to platforms that Anthropic has approved for this.